A game studio has two Anthropic accounts: a Claude Console (Claude Platform) organization for the dialogue tools its engineers build, and a Claude Enterprise (claude.ai) organization where writers and artists use Claude. A developer building one internal admin dashboard goes looking for two base URLs and plans to reuse one credential for both.

Both assumptions need flipping. The Admin API is a single set of endpoints, all under `https://api.anthropic.com/v1/organizations/`, so the dashboard needs just one base URL. The credentials are what differ: Claude Console and Claude Enterprise organizations authenticate with different Admin API keys.

Each organization type also reaches a different subset of the endpoints. Groups, for example, are available only to Claude Enterprise, and workspaces only to Claude Console. The dashboard should store one key per organization and show only the panels that organization type supports.